**What kind of ID is `claude_tag_user_id`?**

*I pulled Claude Tag costs grouped by user and tried joining them to our list of claude.ai user IDs. Nothing matches, and one row has no ID at all. What's going on?*

The IDs come from Slack. When you group the Analytics API's beta cost endpoint (`/v1/organizations/analytics/cost`, available on Claude Enterprise) by `claude_tag_user_id`, each row's `group.claude_tag_user_id` holds a Slack user ID such as `U0123ABCDEF`, not a claude.ai user ID. Match the rows against Slack user IDs instead. The row without an ID is expected too: the value can be null, and a null marks Claude Tag spend with no attributed user, such as a scheduled routine whose creator can't be identified.